Arithmetic on TRES Finance balance amounts needs a conversion first: the `amount` field arrives as a string and has to be passed to `float()`. That field sits inside `balances`, next to `asset { symbol contract { identifier } }` and `fiatValue { value unitPrice fiatCurrency }`. Each wallet result also carries `id`, `name`, `identifier`, `isExchange` and `platforms`, all requested through GraphQL:

```graphql
internalAccount {
  results {
    id name identifier isExchange platforms
    balances {
      amount
      asset { symbol contract { identifier } }
      fiatValue { value unitPrice fiatCurrency }
    }
  }
}
```

This is the wallets-and-balances selection of `tres-asset-balance-validation`, a skill in the TRES Finance plugin for Claude Code.